The repositories that Claude can use are what control Claude Tag's GitHub API requests and Git operations on GitHub in an environment that Anthropic hosts. A Bundle's domain entries, its allow and block rules for hosts, play no role for this traffic: an allow entry won't open it and a block entry won't close it. Adjust repository access to change what Claude reaches on GitHub. The Claude Tag API, which manages domain entries, is in beta and limited to Claude Enterprise organizations.